**Q: Which tools in the Levels connector for Claude create or delete things? I want the exact names.**

The Levels listing in the Claude marketplace shows four tools that create and four that delete.

Creation tools:

- `create_custom_food`
- `create_food_log`
- `create_log`
- `create_recipe`

Deletion tools:

- `delete_check_in_answer`
- `delete_log`
- `delete_manual_lab_results`
- `delete_saved_food`

Levels connects a continuous glucose monitor, food logs and lab results, and its connector brings that data into Claude. These eight tool names match the kinds of data the listing says a user can work with from the chat: logging meals and other entries, deleting any Log, answering check-ins, managing saved foods and recipes, and adding lab results.